**Comparison: two starter projects for thinking on the Claude API**

Anthropic offers two example projects for thinking, the Claude API feature in which Claude reasons through a problem before answering. One is about display and the other is about tools.

| | "Streaming thinking summaries" | "Build an agent that thinks across tool calls" |
|---|---|---|
| What gets built | A view that shows a summary of Claude's thinking as it arrives, then the answer | A small inventory agent |
| What thinking does there | Gives the user something to read ahead of the answer | Lets Claude reason between one tool call and the next |
| Main concern | How thinking blocks stream | Carrying the reasoning from one turn into the next |

**Start from the streaming example when people watch the output.** The part of a thinking block that matters here is its summary, which a request asks for by setting `display` to `"summarized"` in the `thinking` field. Timing depends on the model: Claude Opus 5.6 and Claude Sonnet 5.6 deliver each summary after the reasoning ends, and no request setting alters this. These two models can also return an empty block under `"summarized"`.

**Start from the inventory example when Claude calls tools.** Thinking and tool use work together, and the tool loop gives the application blocks to return to Claude. Here the signature on each thinking block matters. The API answers with a 400 `invalid_request_error` when a returned signature is truncated, changed, empty or missing.

**Combine them for a streamed agent.** In a stream, the signature comes through the `signature_delta` event. Building the message with the SDK's helper keeps that event, so the same block that supplied the on-screen summary can go back to Claude intact.